8am MyCase, the plugin that connects Claude to 8am's MyCase legal practice management software, does more than read data when the firm is on the Advanced MyCase plan. On that plan, Claude can also add and update records for the user. Examples include creating tasks, events, notes, time entries and expenses, and sending a message to a client through the MyCase client portal.